`build-zoom-rest-api-app`, a skill in the Zoom plugin for Claude, gives people new to the Zoom REST API a reading path of five documents:

- API Architecture: base URLs, regional URLs, the `me` keyword, ID vs UUID, time formats
- Authentication Flows: OAuth setup for S2S (Server-to-Server), User, PKCE and Device Code
- Meeting URLs vs Meeting SDK: not mixing `join_url` with the Meeting SDK
- Meeting Lifecycle: Create → Update → Start → End → Delete with webhooks
- Rate Limiting Strategy: plan tiers, per-user limits, retry patterns